**Letting Claude look up inventory on Bedrock**

Dmitri builds software for a warehouse and wants Claude to call his stock lookup function. So far he has asked for replies in a special text format and parsed them by hand. His company reaches Claude through Bedrock using an Anthropic TypeScript SDK release from spring 2024.

Tool use, in which Claude requests calls to tools that the developer defines, fits this job. The SDK added tool use as a beta in version 0.20.0 (2024-04-04). Version 0.22.0 (2024-05-30) made it generally available and available on third-party platforms, adding tools support for Bedrock, Vertex and streaming.

Because Dmitri is on Bedrock, 0.22.0 is the release that he has to reach, since Bedrock tools support arrived there rather than with the beta. The same release added stream event type aliases with a `Raw` prefix.